# Worked example: repairing a React meeting page built on Zoom Client View

Suppose a developer embeds a Zoom meeting in a React single-page app using the Zoom Meeting SDK Web Client View, the full-page mode run through `ZoomMtg`. The reasoning below applies the advice in the `zoom-meeting-sdk-web-client-view` skill from the partner-built Zoom plugin in `anthropics/knowledge-work-plugins`.

**First symptom.** After joining, the developer still sees the app's own shell where the meeting should be. For React and Next apps, the skill notes that this sight, or a blank or black area, can mean that the Zoom UI is drawn behind the app layout. The meeting container, `#zmmtg-root`, has to fill the viewport and stack above other fixed elements. The developer adds the rule that the skill supplies:

```css
#zmmtg-root {
  position: fixed !important;
  inset: 0 !important;
  z-index: 9999 !important;
}
```

**Second symptom.** On a later attempt the join gets partway, the screen goes black, and the console prints `Cannot read properties of undefined (reading 'toString')`. For errors like this one, the skill's instruction is to sanitize optional fields ahead of the `ZoomMtg.join()` call. The developer finds that the payload always includes `userEmail` and `tk`, even when their values are `undefined`. Optional keys of this kind, `zak` among them, belong in the payload only as non-empty strings, so the developer leaves them out of the base `joinPayload` object and attaches them conditionally:

```javascript
if (typeof userEmail === 'string' && userEmail !== '') {
  joinPayload.userEmail = userEmail;
}
if (typeof tk === 'string' && tk !== '') {
  joinPayload.tk = tk;
}
```

With those checks in place, a missing value means that the key is absent from the object passed to join.